Does leaving the port off a hostname open all ports or only the standard ones? In self-hosted Claude Managed Agents the answer depends on the allowlist. For MCP servers, a bare host means any port, which is how `mcp.allowed_hostnames` behaves. For public hosts that sandboxes reach through the egress gateway, a bare host means 443 with `https` and 80 with `http`, and a different port needs its own form, such as `api.example.com:8443`, which permits nothing but that port. That narrower rule belongs to `egress.allowed_hostnames`.